**`graph_client_id` in the Claude for Outlook manifest**

`graph_client_id` is the URL parameter that tells the Claude for Outlook add-in to use an organization's own Entra application. Copy the client ID from that app's Overview page, open the add-in manifest file in a text editor, and search for `https://pivot.claude.ai/?m=`. At the end of each URL beginning that way, inside the quotation marks, append:

```
&amp;graph_client_id=YOUR_CLIENT_ID
```

Leave alone the icon URLs, the support URLs, and any line that refers to a URL by `resid`. Save the file, then upload and deploy it.